**Letting the HTTP layer own trace context headers on Claude requests**

Requests from the Anthropic SDK carry OpenTelemetry trace context and baggage headers unless you say otherwise. In an application whose instrumented HTTP client already adds them, you can leave that job to the HTTP layer and have the SDK stop. Doing so costs you none of the SDK's spans, which continue to be emitted. The environment setting for this is `ANTHROPIC_OPEN_TELEMETRY_PROPAGATION=false`, and the code-level option behind it is `propagation`, offered by all the Anthropic SDKs apart from C#.